**"Allow only the folders on the list": which list Claude Desktop applies**

"Allow only the folders on the list" is the choice in Organization settings > Capabilities that turns on a workspace folder allowlist for Claude Desktop. Owners on the Enterprise plan set it (beta, Claude Desktop 4.29.0 or later). Each computer uses the list for its own operating system. For an SSH session, the list that counts is the one belonging to the computer where the session starts, not the list for the machine it connects to.